**Q: So a spec in Datadog's Temper has to clear several separate checks before it loads, and a small one still finishes almost instantly. Have I got that right?**

You have. Temper is Datadog's kernel that deploys systems from agent-written specifications, and every spec must pass four independent verification layers before the kernel will load it. Symbolic reasoning proves that each guard is satisfiable and each invariant is inductive. Exhaustive state exploration visits every reachable state. The remaining two layers are deterministic simulation and randomized property testing. According to the July 2026 claude.com article on Temper, the whole cascade runs in well under a second on a small spec.